**Debugging a live web application with Claude Code**

A developer sometimes needs to track down a problem in a web application while it is live. Claude Code, which reads codebases, edits files, and runs commands, also integrates with browser workflows. Of the integrations that Claude Code offers, the one recommended when the task is to debug a live web application is Chrome.